**Format of entries in Managed Agents domain lists**

*Q: New to this. For the web tools in Claude Managed Agents, do I paste full URLs into the allow-list? Do wildcards work?*

Neither one works. The `allowed_domains` and `blocked_domains` lists on `web_search` and `web_fetch` expect plain hostnames. Write `example.com`. These three forms are refused with a 400 `invalid_request_error`:

- `https://example.com`, because of the scheme
- `example.com:443`, because of the port
- `*.example.com`, because of the wildcard

You don't need the wildcard anyway, since `example.com` already covers its subdomains. Two details are forgiving: matching ignores case, so `Example.com` and `example.com` mean the same host, and a single trailing `/` is ignored, so `example.com/` is read as `example.com`.